**Decision guide: which of Claude's parallel tool calls to make async**

On the Claude API, a single response from Claude can hold calls to several tools. On a model that supports async tools, such a group can mix ordinary calls with async ones. An async call is one whose first `tool_result` carries `"status": "running"` and whose outcome the application sends afterward as a late result. A tool loop can go through the calls one by one and ask three questions.

**Is the call eligible?** Only a call to a custom tool that the request defines can be async. That rules out calls to server tools, to MCP connector tools, to the wait tool itself, and to Anthropic-schema client tools such as bash, text editor, memory and computer use. Calls made by Claude's code through programmatic tool calling are excluded too, as are calls whose result has `tool_reference` blocks. An agent that runs slow commands through the bash tool should get a custom tool for those commands.

**Is it slow?** Async tools are meant for custom tools that take minutes. A quick call can return its final result, with no `status` or with `completed`. An error is reported with `failed` or with `is_error: true`, and one block can't carry both `status` and `is_error`.

**Does a risky action depend on it?** While an async call runs, Claude can call a tool such as a deploy or a payment before an approval or check has passed. The application's own code has to enforce that gate.

However the calls are sorted, the running results and the answers to the response's other calls go back in the same message. Any request whose `messages` include a running or late result also needs the wait tool entry (type `wait_20261101`, name `wait`) in `tools`, even after every call has ended.